`tunnel.connectTokenSecret` and `tunnel-tls` are the names to check for two pod statuses in a stalled Helm rollout of a Claude Enterprise MCP tunnel. With `CreateContainerConfigError`, confirm that `tunnel.connectTokenSecret` names a Secret containing a `connect-token` key. With `Init:0/1`, see whether the server certificate's Secret or one of its keys is missing. If so, either run setup again or create `tunnel-tls` again.